A furniture retailer's shopping assistant runs in a Claude Platform workspace that was set up months ago with the company's own key. The retailer has since created a second key under a tidier naming scheme, and a developer tries to swap it in. The attempt ends with this message:

```text
This workspace already has a different external key attached.
```

Nothing is wrong with the new key's name, and trying again won't change the result. With customer-managed encryption keys (CMEK), a workspace's key can't be replaced, so attaching a different one is refused.

The retailer has two choices. It can keep the existing workspace on its original key, or it can create a new workspace for the different key.